Having just inherited a territory, an account manager needs to learn who influences a purchase at one of his companies and what has happened there lately. In the Common Room plugin, asking "who's on the buying committee at [company]" or "Research [company]" triggers the `account-research` skill.

The skill handles four patterns: full overviews, targeted questions about a field, honest responses when data is sparse, and answers that combine MCP data with LLM reasoning. It includes web search for recent news and scopes automatically to "My Segments," so queries default to his territory.

It also maps the buying committee and offers candidates for the gaps. When a company is not yet in Common Room, the skill finds it in Prospector, so he can research a company that is new to him as well as an existing account.